**Q: Checking my understanding of Anthropic's clinical trial protocol skill: even minor protocol deviations get reported to the sponsor, but it's the major ones that go to the IRB. Correct?**

Yes. The deviation-reporting guidance in the clinical-trial-protocol skill, part of Anthropic's life-sciences repository, has all deviations reported to the sponsor on two schedules. Major deviations, those affecting participant safety, rights or welfare, data integrity or study results, are reported immediately, within 24 hours. Minor deviations follow routine reporting, sent along with data transmission.

For the institutional review board (IRB), the skill specifies that major deviations are reported per the IRB's own requirements, typically within 5-10 days. That window is described as typical, so the IRB's requirements govern. For documentation, each site maintains a deviation log.